**When thinking, token counts and beta messages arrived for Google Vertex in TypeScript**

Support for thinking came to Anthropic's TypeScript package for Google Vertex on 2025-02-24, in the same release that added claude-3.7: version 0.7.0. Counting tokens had been supported since version 0.6.0 of 2024-12-17. Earlier still, on 2024-10-22, version 0.5.0 of the Anthropic TypeScript Vertex SDK gave developers a beta method for creating messages, `beta.messages.create()`.